**Q: New to pypdfium2 here. I can handle one page, but I figured I'd have to reopen the file for each further page. Is that right?**

No. One loaded document can be looped over directly. The pdf skill reference in the research agent of anthropics/claude-agent-sdk-demos iterates with `for i, page in enumerate(pdf):`. One example renders every page at scale 1.5 and saves it as a JPEG with quality 90, and another extracts each page's text with `page.get_text()`:

```python
import pypdfium2 as pdfium

pdf = pdfium.PdfDocument("document.pdf")

for i, page in enumerate(pdf):
    bitmap = page.render(scale=1.5)
    img = bitmap.to_pil()
    img.save(f"page_{i+1}.jpg", "JPEG", quality=90)

for i, page in enumerate(pdf):
    text = page.get_text()
    print(f"Page {i+1} text length: {len(text)} chars")
```

The `i+1` makes the file names and messages count pages from 1.